Halfway through a birdwatching companion app, its developer starts sketching a second request field for the ready-made abilities she wants from Anthropic. Her own function, which logs a sighting to her database, is already declared, and she assumes anything built in must be configured elsewhere.

The Claude API has one place for all of them. Tools that Anthropic provides go in the request's `tools` array, next to user-defined tools such as her sighting logger.

The distinction she needs to track is where each tool executes. A server tool, such as web search, runs on Anthropic's infrastructure. A client tool, such as bash, has a schema defined by Anthropic, but her application handles the execution. Adding web search leaves the running to Anthropic, while adding bash means her backend must carry out the calls.